Nkechi joined a logistics company last week and got a Linux laptop with Claude Code already set up. Asked to run a terminal security scan, she has no idea which company's cloud serves her model.

The Claude Security plugin's `claude-security` command needs a `--provider` value for a sandboxed scan, and Claude Code can reveal it. She runs `claude`, enters `/status`, and looks for an `API provider` row. `Amazon Bedrock` means `bedrock`, `Google Vertex AI` means `vertex`, and `Microsoft Foundry` means `foundry`. Anything else, `Amazon Bedrock (Mantle)` for example, means she scans in a Claude Code session instead. A base URL row would have to be passed along too.

Her screen shows neither row. An independent user would then pick `anthropic`, but Nkechi uses Claude Code through her organization, so she asks her administrator for the value.